Long-running tasks, memory management and high-quality output over time require a layer above the model, and Notion product manager Eric Liu regarded that layer as essential. What surprised him most favorably was that Notion had none of it to set up, and that all the skills and different packages the team needed spun up easily. He was answering Anthropic's question about what Notion had been spared from building by using Claude Managed Agents, Anthropic's APIs for building and deploying agents.